**Add, skip, or stop? Deciding how to define `/mnt` on a Mac**

To define `/mnt` for a self-hosted Claude Managed Agents worker with memory stores (beta), read the macOS file first with `cat -et /etc/synthetic.conf`, where `^I` marks a tab and `$` a line end.

- `mnt^ISystem/Volumes/Data/mnt$` is present: nothing to add.
- Some other line begins with `mnt`: stop, because `/mnt` is already defined elsewhere.
- The final line has no `$`: run `echo | sudo tee -a /etc/synthetic.conf`, then add the entry.
- Empty output, a missing file, or anything else: add the entry.

Add it a single time, because repeating the command duplicates the line:

```bash
printf 'mnt\tSystem/Volumes/Data/mnt\n' | sudo tee -a /etc/synthetic.conf
```